**Drawing a state diagram for tool calls in Claude Managed Agents. How many branches come out of `{"type": "auto"}`?**

Three, and each call takes exactly one of them:

- **Runs:** the server determined that the call is safe.
- **Denied:** the server evaluated the call as high-risk, so the tool does not run.
- **Pauses:** the server reached no determination, so the call waits for your client to send a `user.tool_confirmation` event.

Don't draw a reviewer on the first branch. A call that `auto` finds safe runs before any person sees it, and its effects may not be reversible, so this permission policy is not a human checkpoint. A tool whose calls a person must review before they run needs the `always_ask` policy instead.